`BetaRefusalFallbackMiddleware`, the Python form of the beta client-side fallback feature, retries refused Claude Messages API requests from inside the SDK. A client that carries it raises an error for any request that sets the `fallbacks` parameter. An app that needs both can keep two clients and send requests that set `fallbacks` from the one that has no middleware.

```python
from anthropic import Anthropic, BetaRefusalFallbackMiddleware

retry_client = Anthropic(
    middleware=[BetaRefusalFallbackMiddleware([{"model": "claude-opus-4-8"}])],
)
plain_client = Anthropic()  # use this one for requests that set fallbacks
```